How long Claude's memory files are retained is up to the developer, because those files sit in client-side storage run by the developer's application. Regarding zero data retention (ZDR), the feature is classed as eligible, subject to restrictions that apply to Covered Models. Both points describe the memory tool on Claude Platform, the persistent file feature available on Claude 4 and later models.